**Our agent's workflow reached the session budget. What shows up on the stream, and can I count on the same signal for every pause?**

Look for `workflow_run.status_idle`. Claude Managed Agents (beta) sends this event when a workflow run goes idle because it was paused, and hitting the session's budget is one example of such a pause. The event includes `workflow_run_id` to identify the run, and it arrives on the session's stream when the agent has dynamic workflows turned on.

You can't count on it for every pause: one that follows an interrupt might not send it. Idle also differs from finished. A run paused at the budget sends `workflow_run.status_running` when it resumes, while the end of a run is reported by `workflow_run.status_ended`.